A news-monitoring service is designing a bug-tracker template for problems spotted in its article-clipping agent, and the developer wonders whether one ticket should match one session. On self-hosted Claude Managed Agents, risk detection offers a finer unit: the finding.

A finding is one risky act in a session. It comes with excerpts from the transcript and a type of risk, for example **Followed a prompt injection**. Most findings also carry a recommended fix, with a link to the page where you make it.

That structure suggests the template's fields: risk type, excerpts, recommended fix, and link. One ticket per finding keeps each ticket about a single act. The fix and link fields should be optional, because not every finding includes a recommendation, and the developer must work out the remedy for those that don't.